# How to wire up filters in a build-dashboard HTML file

These steps follow the filter patterns of the `build-dashboard` skill, which belongs to the data plugin in Anthropic's `anthropics/knowledge-work-plugins` repository on GitHub and generates interactive, self-contained HTML dashboards.

**1. Add a dropdown.** Put a `<select>` inside a `filter-group` div, give it a first option with the value `all`, and call `dashboard.applyFilters()` on change.

```html
<div class="filter-group">
    <label for="filter-region">Region</label>
    <select id="filter-region" onchange="dashboard.applyFilters()">
        <option value="all">All Regions</option>
    </select>
</div>
```

**2. Fill it from the data.** Call `populateFilter(selectId, data, field)`. It leaves the "All" option in place and appends one option for each unique value, found with `[...new Set(data.map(d => d[field]))].sort()`.

**3. Read it.** Use `getFilterValue(selectId)`, which returns the dropdown's value, or `null` when that value is `'all'`. A `null` result means that the filter removes nothing.

**4. Add a date range.** Create two `<input type="date">` fields with the ids `filter-date-start` and `filter-date-end`, each calling `dashboard.applyFilters()` on change. The matching helper, `filterByDateRange(data, dateField, startDate, endDate)`, converts values with `new Date()` and discards rows earlier than the start or later than the end. A row equal to a boundary value stays, and a bound left empty is skipped.

**5. Combine the filters.** The `applyFilters()` method reads every control, rebuilds `this.filteredData` from `this.rawData`, drops any row that fails an active filter, and refreshes the KPI cards (headline numbers), the charts and the table. The skill's template covers region, category, start date and end date:

```javascript
applyFilters() {
    const region = getFilterValue('filter-region');
    const category = getFilterValue('filter-category');
    const startDate = document.getElementById('filter-date-start').value;
    const endDate = document.getElementById('filter-date-end').value;

    this.filteredData = this.rawData.filter(row => {
        if (region && row.region !== region) return false;
        if (category && row.category !== category) return false;
        if (startDate && row.date < startDate) return false;
        if (endDate && row.date > endDate) return false;
        return true;
    });

    this.renderKPIs();
    this.updateCharts();
    this.renderTable();
}
```